**Long analyses come back littered with bold text**

*We have Claude write market analyses over the API. I want real paragraphs and simple headings, nothing emphasized. Is there tested wording I can borrow?*

Anthropic's sample `<avoid_excessive_markdown_and_bullet_points>` prompt targets exactly this kind of long-form content. Its opening part reads:

````text
<avoid_excessive_markdown_and_bullet_points>
When writing reports, documents, technical explanations, analyses, or any long-form
content, write in clear, flowing prose using complete paragraphs and sentences. Use
standard paragraph breaks for organization and reserve markdown primarily for `inline
code`, code blocks (```...```), and simple headings (## and ###). Avoid using **bold**
and *italics*.
</avoid_excessive_markdown_and_bullet_points>
````

Paragraph breaks carry the organization, Markdown stays mainly for code and second- or third-level headings, and bold and italics are discouraged. The full sample goes on to restrict lists. Depending on the model, a prompt that strict can suppress structure the content needs, so review the output on the model you use.